Epidemiologists, public health researchers, policy makers and, more broadly, anyone who analyzes population health trends make up the intended audience of one plugin in the Claude marketplace. Its listing calls it "Perfect for" these groups. The plugin is PopHIVE Public Health Data, which offers near real-time public health data from PopHIVE dashboards.